**Q: I'm new to the anthropics/commerce-agents repo. What is the storefront-mcp-server folder for, and do I need a real store connected before I can try it?**

No real store is needed. By default, storefront-mcp-server serves the mock storefront from the repository's retail example. It lives at `shopping-agent/managed-agents/storefront-mcp-server/` and is the MCP server that the shopping agent calls when the agent runs hosted on Anthropic's Managed Agents API (beta). The server exposes the storefront tools, such as product search, cart changes and order lookups, on top of a `StorefrontBackend`, the piece that connects those tools to your commerce systems. The managed-agents README calls it the reference MCP server and the part you replace.